**Credentials for a self-hosted worker on Claude Models on Google Cloud**

The process that executes tools for a `self_hosted` Claude Managed Agents (beta) environment cannot use a Console-generated environment key on Claude Models on Google Cloud (Anthropic managed). It presents Google Cloud credentials instead, backed by a role on the project. Two roles are sufficient. One of them, `roles/claude.admin`, brings organization-level access along with it; the role that avoids this extra access is `roles/claude.user`.